A veterinary clinic's front-desk agent updates each receptionist's task board through an outside service. Today the backend pulls a token from its own encrypted store and attaches it to every request, and the developer is tired of maintaining that store.

Claude Managed Agents has vaults for this job (beta, header `managed-agents-2026-04-01`). A vault is the collection of credentials associated with one end user. The setup has three steps:

1. Create a vault for the receptionist, in Python with `client.beta.vaults.create(...)`.
2. Add that person's third-party credentials with `client.beta.vaults.credentials.create(...)`.
3. Reference the vault by its ID when creating the session.

Each credential is registered once. After that, tokens no longer travel with every call, and the clinic's backend needs no secret store of its own. Vaults are workspace-scoped, so any API key with access to the workspace can reference them when creating a session.